**I wrote my own session storage class for the Claude Agent SDK in Python. How can I check that it behaves the way the SDK expects?**

Run the conformance harness that ships with the SDK. `run_session_store_conformance` asserts that an adapter satisfies the behavioral contracts of the `SessionStore` protocol, and it applies equally to a new adapter and to a reference adapter copied into your project. Pass it a callable that builds your store, here called `MyStore`:

```python
import pytest
from claude_agent_sdk.testing import run_session_store_conformance

@pytest.mark.anyio
async def test_my_store_conformance():
    await run_session_store_conformance(lambda: MyStore(...))
```

A pass proves correctness, not resilience. Before production, load-test the adapter under the throughput you expect.